**Someone changed our telemetry destination's URL. How do I see the old value in the Compliance API?**

Call `GET /v1/compliance/activities` and find the `platform_telemetry_destination_updated` activity. Its optional `updates` array holds field-level value changes, always in this order:

1. `endpoint_url`, when the endpoint URL changed
2. `traces_endpoint_url`, when the traces URL changed
3. `traces_content_mode`, when the content mode changed
4. `workspaces`, when the workspaces type ("all", "include" or "exclude") changed

An entry appears only for a field that changed. If the update touched none of these four, the array is empty, because previous and current values are recorded only for them. The separate `updated_fields` array names the configuration fields whose value changed, such as "headers" or "state", and never includes header names or values.